# Design note: a cleanup job for Managed Agents sessions that use workflows

**Scope.** The job archives or deletes finished Claude Managed Agents sessions (beta, header `managed-agents-2026-04-01`). Some sessions contain workflow runs, which are executions of agent-written programs whose agents work in session threads that the server creates.

**Decision 1: end the runs before touching the session.** Archiving or deleting a session with an open run is unpredictable. The request might succeed, or it might return 400 regardless of the session's status, with `error.details.error_code` possibly set to `"workflow_run_open"`. The job therefore asks the agent to stop its runs, or waits for each to end, and sends the archive or delete once the session is `idle`. An idle status alone is not enough, because a run can still be open.

**Decision 2: leave run threads to the server.** The server archives a run's threads itself, so the job has no thread step. An attempt to archive one while its run is open, in either the running or the idle state, returns 400 with `"workflow_run_open"`. The exception is a thread that the server has already archived.

**Decision 3: expect late tool answers.** A tool worker may finish after the server has archived the thread that made the call. Its result has no effect and can come back as a 400. On that error, the worker finds the call's thread in the thread list. A status of `terminated` means the result was too late, and the worker drops it without retrying.

**Decision 4: do not log a confirmation's 200 as an execution.** A tool confirmation that arrives too late also returns 200, so that status does not show that the tool ran.